**Avoiding an exception at the last page in anthropic-sdk-java 2.0.0**

Asking for another page when none can be fetched throws in version 2.0.0 of Anthropic's Java SDK. That behavior arrived on 2025-05-22, when `getNextPage` and `getNextPageParams` gave way to new methods with non-optional return values. The guard is `hasNextPage()`, and the two methods it protects are `nextPage()` and `nextPageParams()`.

```java
while (page.hasNextPage()) {
    page = page.nextPage();
}
```